# Questions and answers: how will MCP Server Cards change?

MCP Server Cards are static metadata documents that describe remote Model Context Protocol (MCP) servers before a client connects. SEP-2127, created 2026-01-21 and now Final, chartered the extension. The answers below reflect that accepted design.

**Should I build against the version that was reviewed?**
No. Review used snapshot `526201bb` of the `experimental-ext-server-card` repository, and that snapshot is historical. Build against the current, versioned extension specification.

**Can the format break under my implementation?**
Under the rules of SEP-2133, the maintainers of an extension may develop its specification independently while keeping it backward compatible. A breaking change needs a new extension identifier.

**Will cards ever list tools, resources and prompts?**
They may, but not before groundwork is done. SEP-2127 says a follow-on SEP should deal with prerequisites first and names variant enumeration and clear consumer contracts as examples. Advertising these primitives prematurely would risk disadvantaging dynamic servers and would tempt clients to depend on information that may be incorrect.

**What about MCP capabilities and extension support?**
The initial format advertises neither. Both describe behavior negotiated at runtime, and the result can vary with the client, identity, configuration and deployment state. Live protocol negotiation still provides them. Fields for them can come in a future revision, once that revision defines how static claims relate to runtime variants.

**What does a card already tell a client about compatibility?**
It carries `supportedProtocolVersions`, from which a client can work out whether attempting a connection is possible.

**Does my server have to adopt cards?**
It does not. The extension is optional and additive, and servers that skip it go on working through standard MCP connections and runtime discovery.